**Q: I've managed engineering teams for years and I'm wary of commit counts, because habits differ so much between teams. I assume Claude Code's commit metric has the same weakness?**

It does, and the Claude Code ROI guide in the anthropics/claude-code-monitoring-guide repository gives that exact reason. The telemetry metric `claude_code.commit.count` measures commits made with Claude assistance. The guide rates it medium reliability because the number varies by team commit practices: some teams commit frequently, and others commit in large batches. That rating places it below `claude_code.pull_request.count`, which is rated high, and above `claude_code.lines_of_code.count`, which is rated low.